**Q: I force Claude to call my extraction tool so I always get JSON back. On Claude Sonnet 5.6 that's a 400 now. How do people do this instead?**

Forced tool use is unsupported on Claude Fable 5.2 and 5.1, Claude Mythos 5.2 and 5.1, Claude Opus 5.6 and 5.5, and Claude Sonnet 5.6 and 5.5. Sending `tool_choice: {type: "any"}` or `{type: "tool", name: ...}` yields 400 `tool_choice: type "tool" and "any" are not supported for this model.` The same happens on `count_tokens` and in Batches.

You have two routes. One is automatic choice plus a prompt instruction telling the model to use the tool, with `strict: true` so the arguments are schema-valid:

```json
"tool_choice": {"type": "auto"}
```

The other is structured outputs.